A startup founder's board wants the token bill cut, though she has evidence that the spending brings in more than it costs. She is looking for how another executive reasons about this.

Ramp CTO Rahul Sengottuvelu made an argument on the point in Anthropic's Office Hours interview "Building for the model that doesn't exist yet." It carries a condition: if you are in positive ROI (return on investment) territory, where you know that every dollar spent on tokens makes more than $1, "you actually don't want to be minimizing costs." He said Ramp also expects the cost of the level of intelligence that the Fable model has to decrease over time, as it has for the last few years. Ramp would rather have everybody there become familiar with and really good at pushing the frontier, "making it sweat on hard problems sooner than later."